`storage_verification_failed` is the value of `error.details.error_code` in the 400 error that the Admin API's External Storage activate request returns when a check on an Amazon S3 bucket fails. External Storage is your bucket registered as customer-owned storage for Enterprise Frontier Safeguards (EFS), in beta. The response's `error.details.failed_checks` lists every problem as an object with `check`, `role`, and `message`. Fix each problem listed, then call activate again. The `already_registered` check has a separate fix.